A company on the Claude Enterprise plan whose developers sign in to Claude Code through their subscription will not find that activity in the Claude Code Analytics API, since subscription usage is attributed to the claude.ai organization. To retrieve it programmatically, the company turns to the Claude Enterprise Analytics API. That choice is limited to Claude Enterprise organizations; customers on other plans, such as Pro, Max or Team, can't use it.